Someone running Ubuntu or Debian who wanted Anthropic's desktop app could install it from 2026-06-30 onward. The installer format was a .deb package, and both x64 and arm64 machines were covered. The version that brought this was Claude Desktop v1.17377.1, the release that added Linux support. Debian and Ubuntu were the only Linux distributions that the release named.